Amazon Bedrock lets developers build agents that execute tasks. These agents do their work using the developer's enterprise systems and data sources. Agent building is one of the capabilities of Amazon Bedrock, the fully managed service that offers foundation models from leading AI companies, including Anthropic's Claude models, through a single API for creating generative AI applications.